An internal pre-read and an external agenda, saved to Notion in organized and linked form, are the products of a meeting prep workflow in Anthropic's article "Extending Claude's capabilities with skills and MCP servers" (December 2025). Retrieval and saving are done by a Notion connection using the Model Context Protocol (MCP). A skill chooses the pages to search among projects, previous meetings and stakeholder info, structures the two documents, and as the last step ensures they match formatting standards. The skill in that workflow is Notion's Meeting Intelligence.